# Porting guide: refusal fallback names across Claude SDK languages

Seven Claude SDKs include a beta middleware that retries a refused message request (`stop_reason: "refusal"`) with fallback models. Moving an integration between languages means translating three things: the middleware's name, the way its state object is created, and the way that state is passed.

**Python** calls it `BetaRefusalFallbackMiddleware`. Create the state with `BetaFallbackState()` and apply it in a `with state:` block.

**TypeScript** exposes a function, `betaRefusalFallbackMiddleware()`. The state is `new BetaFallbackState()`, supplied in the `fallbackState` request option.

**C#** names it a handler, `BetaRefusalFallbackHandler`. The state comes from `BetaFallbackState.Create()` and is applied with `using (state.Use())`.

**Go** keeps everything in `betafallback`: `betafallback.BetaRefusalFallbackMiddleware()`, the state `&betafallback.BetaFallbackState{}`, and `betafallback.WithBetaFallbackState(state)` to pass it.

**Java** names it an interceptor, `BetaRefusalFallbackInterceptor`. Build the state with `BetaFallbackState.create()` and attach it through `RequestOptions.builder().fallbackState(state)`.

**PHP** drops the beta prefix from the middleware, `RefusalFallbackMiddleware`, but keeps it in `new BetaFallbackState()`. The state goes in either the `fallbackState` request option or the constructor's `state`.

**Ruby** uses `Anthropic::BetaRefusalFallbackMiddleware` and `Anthropic::BetaFallbackState.new`, passed as `request_options: {fallback_state: state}`.

No equivalent exists in the Rust SDK or the `ant` CLI.

One option doesn't survive every port. Python, TypeScript, C#, Java and Ruby accept `betas`, the list of betas attached to each request that the middleware handles, with `fallback-credit-2026-07-01` as the default. Setting it to an empty list sends no betas, and refusals then arrive without the credit token that a retry would otherwise carry. Go and PHP have no such option and send `fallback-credit-2026-07-01` every time.